# Deleting a Linked billing app in the Claude Console

Linked billing is a beta feature of Claude Platform OAuth. Customers link their own organizations to a developer's app, and the developer bills requests to them. Deleting such an app is permanent and affects every customer at once, so the order of work matters.

**Tell your customers first.** Anthropic sends them no email about the deletion, so the notice has to come from you.

**Know what stops.** Deletion unlinks every customer and has no undo. Requests that bill a customer are refused, all OAuth tokens are revoked, and the client ID no longer works.

**Delete the app.**

1. Open the app's **Settings** tab, and save or discard any unsaved changes.
2. Find **Danger zone** and click **Delete app**.
3. Confirm with **Delete app**.

The OAuth apps page in the Console offers a second route: the menu on the app's row has **Delete**.

**Plan for a fresh start if you come back.** To offer Linked billing again, you create a new app and have each customer link it. The replacement gets a different client ID and begins in testing, where only the test users you name can link.

Spend caps are also left behind. A spend cap is the customer's limit on what you can bill them each month, and the approval page, where a customer agrees to link, calls it a monthly spend limit. Caps set for the deleted app don't carry over to the new one. Anyone who links while the new app is in testing must set a cap of $50 USD or less.